Getting a reply from Claude Opus 5.5 even when fast mode is rate limited takes a wrapper that sorts exceptions by type. In the Python SDK, `anthropic.RateLimitError` leads to deleting `params["speed"]` when it equals `"fast"`. An `anthropic.APIConnectionError`, or an `anthropic.APIStatusError` whose `status_code` is at least 500, leads to a resend while attempts remain. Any other status error under 500 propagates. The wrapper turns off SDK retries through `with_options`.

```python
client = anthropic.Anthropic()


def create_message_with_fast_fallback(max_retries=0, max_attempts=3, **params):
    try:
        return client.with_options(max_retries=max_retries).messages.create(**params)
    except anthropic.RateLimitError:
        if params.get("speed") == "fast":
            del params["speed"]
            return create_message_with_fast_fallback(max_retries=max_retries, **params)
        raise
    except (
        anthropic.APIStatusError,
        anthropic.APIConnectionError,
    ) as error:
        if isinstance(error, anthropic.APIStatusError) and error.status_code < 500:
            raise
        if max_attempts > 1:
            return create_message_with_fast_fallback(
                max_retries=max_retries, max_attempts=max_attempts - 1, **params
            )
        raise


message = create_message_with_fast_fallback(
    model="claude-opus-5-5",
    max_tokens=1024,
    messages=[{"role": "user", "content": "Hello"}],
    speed="fast",
    max_retries=0,
)
```